Each morning, the owner of a landscaping company wants new leads to appear in her daily brief, and she worries that linking her lead tool will leave something running and charging her all night. The build-connector skill in Anthropic's small-business plugin uses on-demand actions as its default Zapier mode, and that mode fits her need.

With on-demand actions, Zapier's MCP server exposes the tool's actions and Claude calls them only when a skill runs. Nothing is scheduled, nothing polls, and her Zapier dashboard holds no Zap, which is Zapier's standing background automation. Zapier tasks are spent only on actual use. Her lead pull happens when the morning brief runs, and a record lookup happens when she asks for one. According to the skill, this mode is what most scopes need.